Usually two to five patents, those with the closest technical mapping to a product, get an element-by-element comparison. Each independent claim receives its own chart with three columns: the claim element, whether the product practices it (yes, no, possibly, or depends on construction), and the basis for that answer. Rows begin with the preamble and continue through every element. This exercise, the claim-chart first pass, is the central step of `fto-triage`, the freedom-to-operate triage skill in the ip-legal plugin of Anthropic's claude-for-legal repository.